**A staging workload needs Claude API access too**

Production already authenticates to the Claude API from AWS through Workload Identity Federation, and staging is next. Loosening the production rule's `subject_prefix` so that it also covers staging is the wrong move. Create a new federation rule for staging, and later another for development, so each environment has its own. In every one of those rules, keep the `match` block as narrow as that workload's use case allows.